**Q: In a self-paced `/loop` in Claude Code, who decides when the next run happens? And how does the loop ever end?**

Claude decides, using the built-in `ScheduleWakeup` tool. As each iteration of a self-paced `/loop` finishes, Claude calls `ScheduleWakeup` to choose when the following iteration starts. The time it picks falls between one minute and one hour out.

Ending the loop goes through the same tool. Claude calls `ScheduleWakeup` with this input:

```
stop: true
```

That call cancels the pending wakeup, and the loop ends. If you write hooks and want to see whether a wakeup is waiting, look at the input that Claude Code passes to a Stop hook: the pending wakeup is listed there under `session_crons`.